A dashboard that lists Agent Skills with a label, a newest version, and an origin reads different fields after its Claude API requests drop the `skills-2025-10-02` header. The origin test that compared `source` to a string like `"custom"` now meets an object and has to look at `source.type`. The newest version pointer, formerly `latest_version`, is found under `latest_version_id`. For the label, the beta's `display_title` has been renamed `display_name`.